To publish a packaged plugin to a Claude Enterprise organization from Python, open the archive in binary mode and pass it as the only item in the `files` list of `client.organization.plugins.create()`, the Plugins API create method in the Anthropic Python SDK. Before putting this in a build script, account for the fact that a failed upload can be resent by the SDK on its own.

```python
import anthropic

client = anthropic.Anthropic()

with open("dist/sales-toolkit.zip", "rb") as archive:
    plugin = client.organization.plugins.create(
        files=[archive], release_notes="First release"
    )

print(plugin.id, plugin.served_version_id)
```